**Base64 tool output as a classifier trigger on Claude Fable 5.1**

Base64-encoded data that a tool places in the model's context is one of the situations that make safety-classifier false positives more likely on Claude Fable 5.1. A false positive is a benign request blocked in error, and the response carries `stop_reason: "refusal"`. Anthropic's recommended fix targets the toolset: take the tools that return base64 into the context out of the agent.